A first choice of spending limits in Claude Enterprise isn't permanent: the numbers can be revised freely, with every revision taking effect from that point on. The place to set them is organization settings, which hold the organization's monthly ceiling, the per-member caps that groups pass to their members, and any individual overrides. Together these are the organization's spend caps.